**Q: I've typed my MCP server into the config file, and Claude for Desktop is still open in another window. Am I done?**

Two steps remain. After adding a Model Context Protocol (MCP) server under the `mcpServers` key of `claude_desktop_config.json`, save the file, and then restart Claude for Desktop. For example, once the C# tutorial's "weather" entry, which launches `dotnet run --project /ABSOLUTE/PATH/TO/PROJECT --no-build`, is in place, saving and restarting finish the setup.

Keep in mind that the MCP UI elements appear in Claude for Desktop only when at least one server is properly configured. If they are absent after the restart, look over the entry you added.